**Oral exam practice: environments, sessions and vaults in Claude Managed Agents (Ruby SDK)**

An examiner poses four situations about Claude Managed Agents, whose beta API lives under `client.beta` in Ruby. A model answer follows each one.

**You inherit a project and hold no notes on its environments. Where do you start?**

I call `client.beta.environments.list` to get the environments. Once I have an ID, which begins with `env_`, `client.beta.environments.retrieve(environment.id)` fetches that one alone.

**One environment is obsolete, but sessions are still working in it. What do you call?**

I archive it with `client.beta.environments.archive(environment.id)`. It becomes read-only and the existing sessions carry on. Deleting is not available here, since `client.beta.environments.delete(environment.id)` goes through only if no session references the environment.

**A single session is no longer wanted. Does that involve the environment calls?**

It does not. Sessions have their own removal method, `client.beta.sessions.delete(session.id)`.

**An agent declares MCP servers, and their credentials sit in two different vaults. Can one session use both?**

Yes. A vault holds credentials for the MCP server URLs that the agent declares, and the `vault_ids:` parameter is an array, so it accepts one vault or more. With two existing vaults I would write:

```ruby
session = client.beta.sessions.create(
  agent: agent.id,
  environment_id: environment.id,
  async_tools: {type: "enabled"},
  vault_ids: [first_vault.id, second_vault.id]
)
```

For one vault I keep the brackets and write `vault_ids: [vault.id]`.